**Worked example: indexing old Zoom recordings with Scribe**

A team has meeting recordings that Zoom manages and wants fresh transcripts in its own search index. The `scribe` skill in the partner-built Zoom plugin (anthropics/knowledge-work-plugins) is a reference for Zoom AI Services Scribe, and two of its high-level scenarios combine to cover this job.

**Step 1: export the recordings.** The skill describes re-transcription of Zoom-managed recordings as something done after exporting them to your own storage. For stored Zoom recordings it pairs the plugin's `rest-api` skill with `scribe`, so the team draws on both.

**Step 2: authenticate and submit.** The skill's core workflow begins with Build-platform credentials and an HS256 JWT (a signed JSON Web Token). Batch mode is the choice for stored archives or large sets, and an asynchronous batch job is submitted here:

```
POST /aiservices/scribe/jobs
```

**Step 3: load the transcripts.** The skill's webhook-driven ETL (extract, transform, load) scenario is a pipeline that writes transcripts to your database or search index. The team receives webhook notifications about the batch job, then persists and post-processes the transcript JSON. Per-file results can be inspected at:

```
GET /aiservices/scribe/jobs/{jobId}/files
```

**Step 4: check and debug.** For operations, the skill includes `RUNBOOK.md`, a 5-minute checklist that serves for preflight checks and for debugging.